The add-group-member endpoint and the invite field `rbac_group_ids` are the Admin API's two routes into a Claude Enterprise group. `POST /v1/organizations/rbac_groups/{rbac_group_id}/members` takes the `user_id` of someone who already belongs to one of the enterprise's organizations. `rbac_group_ids`, sent with `POST /v1/organizations/invites`, lists groups to assign when a person who has not yet joined accepts the invite. When that list is non-empty, the key needs `write:rbac_groups` in addition to the `write:members` scope that invites require.